A Claude Code plugin's marketplace entry may point to a repository or `ref` that does not exist, and the remedy is to have the marketplace's owner correct the entry. Refresh your catalog after their fix and before another attempt. A machine unable to reach `github.com` is the other thing to rule out, alongside confirming repository access and git credentials. With those settled, repeat `claude plugin install` from the shell. These extra steps apply when the plugin clone's error says `The retry over SSH failed too`.